Clean shutdown of a Zoom Contact Center integration involves two actions: ending the channel session and releasing service resources cleanly. An integration built for iOS has one more item to check, which is forwarding the app lifecycle callbacks. This cleanup guidance, including the iOS note, is found in the Contact Center Android 5-Minute Preflight Runbook that is part of the Zoom plugin for Claude.